**My HTTP library appends `charset=UTF-16` to the `Content-Type` header, and plugin uploads now fail with a 400. Related?**

Yes. The Claude Enterprise Plugins API returns 400 with the error code `unsupported_charset` when the `Content-Type` header of an upload names a charset it doesn't accept. The same check applies to `validate_archive` requests.

Three charsets are accepted: UTF-8, ISO-8859-1 and US-ASCII. UTF-16 is not one of them, so the request is refused. You have two fixes. Configure the library to leave the charset out of the header, because a request with no charset is fine, or have it name one of the three accepted values. Confirm the diagnosis by reading `error.details.error_code`, as 400 covers many other kinds of invalid input.